**What is the `advisor-tool-2026-03-01` header for? I found it in a teammate's Claude API request.**

That beta header turns on the advisor tool, which Anthropic launched in beta on April 9, 2026. The tool paired two models in different roles. A faster model, the executor, produced the bulk of the tokens. A higher-intelligence model, the advisor, supplied strategic guidance in the middle of generation. The launch targeted long-horizon agentic workloads, meaning agent tasks that run over many steps. For those, quality came close to what the advisor model would reach working alone, while most token generation was charged at the executor model's rates. Your teammate included the header because requests using the beta advisor tool needed it.